**Q: I'm fairly new to building agents and keep hearing about the "advisor strategy" with Claude. What is it, and what's the point?**

The advisor strategy is Anthropic's name for pairing two Claude models in different roles. Opus serves as the advisor, and Sonnet or Haiku serves as the executor, meaning the model that actually carries out the task. According to Anthropic, the pairing brings near Opus-level intelligence to agents while keeping costs near Sonnet levels. When Anthropic described the strategy on April 9, 2026, it said developers who wanted a better balance of intelligence and cost had converged on this pattern. The evaluations Anthropic published that day used Opus 4.6 as the advisor, with Sonnet 4.6 or Haiku 4.5 as the executor.